# Decision guide: where to change a web tool setting in Claude Managed Agents

Developers used to the Messages API web search and web fetch server tools adjust domain filters request by request. Claude Managed Agents keeps the names `allowed_domains` and `blocked_domains` but defines them once on the agent. A change therefore means choosing between an agent update, a session tools update, or both.

**Should new sessions use the changed setting?** Update the agent.

**Did an existing session stop with `session.error` over a web tool setting?** Update both. A setting that passed validation when saved is tested again the first time the session initializes `web_search` or `web_fetch`. If it has since become invalid, the session reports the error, goes `idle` and makes no second attempt. Correct the session through a tools update, apply the fix to the agent for future sessions, and then send a fresh `user.message`.

**Do all threads of a multiagent session need different domain limits?** Update the tools of the idle session. This alters the coordinator's lists, and the change reaches each thread starting with that thread's next turn.

**Does one roster agent's own list need to change in an existing session?** A session tools update does not do that. Roster agents, the agents available to the coordinator, hold the lists that were defined when the session was created.

**Is the setting you want available at all?** Some Messages API habits do not carry over, wherever you put them. The Managed Agents web tools have no `max_uses`, no `citations` and no `cache_control`. Each domain list stops at 64 entries, and `web_fetch` domains cannot include a path.